**Should I fix my tool's return value or its description? Claude's script chokes when parsing my revenue data.**

Check both. In programmatic tool calling (code execution tool `code_execution_20260120` or later), Claude's code deserializes each tool result, so the tool must return string data that can be deserialized. JSON works well:

```json
{
  "role": "user",
  "content": [
    {
      "type": "tool_result",
      "tool_use_id": "toolu_01",
      "content": "[{\"customer_id\": \"C1\", \"revenue\": 45000}]"
    }
  ]
}
```

The tool description should then document that output format clearly, including the JSON structure and field types. For this tool, state that it returns a JSON array of objects with a string `customer_id` and a numeric `revenue`. The `content` must be a string or `text` blocks; image, document and other block types are rejected.